**Q: I keep missing contracts in keyword searches because they word the same clause differently. A colleague said Databricks Vector Search with Claude could help, but I can't find anything by that name.**

Vector Search is now called AI Search, so look for the Databricks AI Search Server connector. AI Search consists of semantic search indexes built on your organization's documents and datasets. Through that connector, Claude finds content by meaning, so conceptually similar passages can turn up even when the exact keywords don't match.

Your contract problem is a typical fit. The capability is particularly useful for contracts, research reports, customer feedback, and technical documentation, where similar concepts are expressed in different ways. Claude searches the indexes in your Databricks workspace, so the contracts need to be among the documents that are indexed.